With a single day to deliver a prototype, a product manager is tempted to skip planning and start building at once. The Tekton team, who won Anthropic's Claude Opus 4.8 Build Day hackathon in June 2026 with a 3D reconstruction platform, advised the opposite: map the whole project before building any of it. Austin Burgess described their method: "We built an entire PRD and a Notion board with around 50 tickets, one for each specific task." A PRD is a product requirements document. The plan laid out the complete project end to end and stated exactly what the team wanted at each step. Once it was set, Burgess broke the build into separate workflows and ran them in parallel.